The Tool Annotations Interest Group of the Model Context Protocol (MCP) treats the granularity of annotations as an open question in its charter. Two options frame it: a few well-defined hints, or a richer, extensible vocabulary. The charter does not pick one. For reference, the current set of MCP tool annotations has four members, which are `readOnlyHint`, `destructiveHint`, `idempotentHint` and `openWorldHint`.